The cost and usage endpoints of the Claude Enterprise Analytics API report token usage and cost, and they follow a different freshness model from the per-day engagement snapshots. Their data is typically available within 4 hours of the underlying usage, although it might take up to 24 hours. Reported values can change later, and no fixed date exists after which a month's values are final.